**Q: Streaming-input chat app on the TypeScript Claude Agent SDK. After a while every new message ends in `error_max_budget_usd`, even tiny ones. Isn't `maxBudgetUsd` per message?**

No. With streaming input, the budget total keeps accumulating across messages in the conversation. Once spend reaches `maxBudgetUsd` (`max_budget_usd` in Python), later messages in that same conversation end with the `error_max_budget_usd` result, however small they are.

A `/clear` starts the budget over. You can detect the condition in your message loop:

```typescript
if (message.type === "result" && message.subtype === "error_max_budget_usd") {
  console.log("Conversation budget reached");
}
```

Choose a cap with the whole conversation's spend in mind.